Omar has twenty migration tickets ready and is tempted to paste them all to Claude at once. His worry is getting twenty results that target the wrong branch.

In Claude Code's Projects (public beta on Pro, Max, Ultra, Team, and Enterprise plans), Claude starts a thread for each task, so a new project deserves some preparation before a batch. Omar first writes project instructions, the brief that every thread starts from: which branch to target, how a thread checks its work, and what needs his go-ahead. Next he sends one small piece of the real work, or starts one of the threads Claude suggested if it offered any. When that thread finishes, he opens it to see how it reports back and what it did on its branch. That shows him whether it assumed something wrong or couldn't reach what it needed.